Statistics for audio, video and screen sharing in an embedded Zoom meeting each arrive on their own event: `audio-statistic-data-change`, `video-statistic-data-change` and `share-statistic-data-change`. Changes in activity use three other names. The current speaker comes through `active-speaker`, a change of video state through `video-active-change`, and share status through `active-share-change`. All six are events of Zoom's Component View (`ZoomMtgEmbedded`), as documented by the Zoom plugin in anthropics/knowledge-work-plugins.

```javascript
client.on('active-share-change', (payload) => {
  console.log('Share status:', payload);
});

client.on('share-statistic-data-change', (payload) => {
  console.log('Share stats:', payload);
});
```